**Q: `exit 2` from a `TaskCompleted` hook: what happens?**

Two things happen in Claude Code. The task is not marked as completed, and whatever your script wrote to stderr is fed back to the model as feedback. `TaskCompleted` is the hook event that runs when a task is being marked as completed, so exit code 2 is how a command hook keeps a task from closing.

Since the stderr text is what the model receives, state what failed and redirect it with `>&2`:

```bash
echo "Lint checks failed. Fix them before completing this task." >&2
exit 2
```